**No roles, or no answer?**

Mei-Ling maintains a nightly job at a game studio that flags Anthropic access groups with no roles attached. One morning it flags a group that had several roles the day before, and she has to decide whether someone really removed them.

Her job relies on the `anthropic_beta_rbac_group` data source in the public beta Anthropic Terraform provider, which reads an RBAC (role-based access control) Group. Its `role_ids` attribute lists the RBAC Role IDs attached to the group. Looking closer, she finds that the value came back as `null`.

For `role_ids`, `null` means role data was temporarily unavailable, which is different from an empty list. The way to tell the two apart is to retry. Mei-Ling changes the job so that `null` triggers another read and only an empty list raises the flag.